A maintainer of an internal fork made local edits to Anthropic's example agent server before it changed repositories. To port those edits, she wants the original code exactly as it last stood, so she can compare it with her copy, but the old folder now shows a notice about the move.

The last version of the Managed Agents MCP server code that lived in anthropics/claude-cookbooks is available at commit `6b671ef`, under `managed_agents/cma-mcp`:

```
https://github.com/anthropics/claude-cookbooks/tree/6b671ef60ada2a8d3b0c07cadb424172da5135f5/managed_agents/cma-mcp
```

That link shows the `cma-mcp` directory as it was at that commit. The example has since moved to anthropics/claude-quickstarts, at `managed-agents/mcp-server-typescript`, so she can compare her fork against `6b671ef` to isolate her own changes and then apply them to the version in the new location.